**I remember the Chat file analysis sandbox being offline. Do we have to turn something on to give it network access after upgrading Claude Desktop on 3P?**

No configuration change is needed. Network access for the advanced file analysis sandbox, where Chat in Claude Desktop on third-party (3P) runs code against attachments, requires Claude Desktop 2.42304.0 or later. After a device updates from an earlier version, sandbox commands can reach the hosts already in `allowedEgressHosts`, in existing conversations too.

Review the list with that in mind. Web fetch in Chat uses it as well, so hosts listed for fetching become reachable by commands, unless an entry opens the host to web fetch alone. By default, commands run without an approval prompt and can upload anything the sandbox can read.